A solar-proposal writer onboarded a new installer, and its calls return 403 `linked_billing_required`. They already set `bill_to: "user_profile"` in `billing_policy`, and the profile is linked to the installer's organization, not the developer's. That rules out the first two causes.

The third concerns the user profile itself. In linked billing (Claude Platform OAuth, beta), an organization that Anthropic has limited to billing customers gets this refusal from the Claude API when the profile's `access_type` isn't `passthrough`. Update the profile with:

```json
"access_type": "passthrough"
```

An immediate retry may still fail, because the change can take about 10 minutes to take effect. Wait that long before concluding that the update didn't work. Covering the gap at the developer's own cost isn't possible, since an organization under this limit can't pay for requests itself.